When one workspace should no longer appear on a telemetry destination's workspace list, the Claude API handles the change with an HTTP `DELETE` request. The path names the destination first and the workspace second: `/v1/organizations/telemetry_destinations/{destination_id}/workspaces/{workspace_id}`. This operation is called Remove a Telemetry Destination Workspace. It works on one workspace per request, and it needs that workspace to be on the list already, since a workspace that isn't listed produces a 404.